"Zero Trust for AI agents," an article that Anthropic published on May 27, 2026, argued that AI-accelerated offense is already a present matter. Its wording was "This is not a future concern," and the reason it gave was that models can already find serious vulnerabilities that traditional tooling and human reviewers have missed for years.